Organization settings > Organization is where Owners on an older Claude Enterprise plan purchase or reassign the seats that include Claude Code, Anthropic's command line coding tool. The relevant seat types are Chat + Claude Code (usage-based billing) and Premium (seat-based billing). New and self-serve Enterprise plans don't need this step, since their single Enterprise seat already includes Claude Code.